# How to handle a Managed Agents webhook in Python

A receiver for Claude Platform's Managed Agents webhooks, the notifications Anthropic POSTs when a resource changes state, does three things once the signature is verified: it branches on the event kind, loads the resource, and acknowledges the request. This Flask handler uses the Anthropic Python SDK's beta webhooks and sessions APIs.

```python
import anthropic
from flask import Flask, request

client = anthropic.Anthropic()  # reads ANTHROPIC_WEBHOOK_SIGNING_KEY from env
app = Flask(__name__)


@app.route("/webhook", methods=["POST"])
def webhook():
    try:
        event = client.beta.webhooks.unwrap(
            request.get_data(as_text=True),
            headers=dict(request.headers),
        )
    except Exception:
        return "invalid signature", 400

    data = event.data
    match data.type:
        case "session.status_idled":
            session = client.beta.sessions.retrieve(data.session_id)
            notify_user(session)

    return "", 204
```

Here `notify_user` stands for your own application function, and duplicate filtering is omitted to keep the three steps visible.

**Step 1: branch.** Match on `data.type`. The envelope's outer `type` is only `"event"`, so matching on it would never reach the `session.status_idled` case.

**Step 2: fetch.** The notification carries identifiers and no current state, so retrieve the session. Pass `data.session_id`, the ID named for the resource, and avoid the deprecated `data.id`.

**Step 3: acknowledge.** Any status in the 2xx range tells Anthropic that the delivery was received. This handler answers 204 with an empty body, and a 200 would acknowledge it equally well. Since the `return` comes after the `match`, a verified event with no matching case also gets the 204.